**Exam question with model answer: reasoning in a multi-step support agent**

*Question.* A support agent on the Claude API uses Claude Fable 5.1 with thinking. To answer one customer, it looks up an account, then checks a shipment, then writes a reply. Explain (a) where Claude can reason, (b) what happens to that reasoning during the exchange, and (c) which resources it consumes.

*Answer.*

(a) An agent that uses tools can think before its first call and again between calls, for example after reading the account and before choosing to check the shipment. On Claude Fable 5.1, reasoning between tool calls always appears in thinking blocks. A block is not guaranteed on each request, because Claude judges the need anew every time. Most of the reasoning typically comes in the first request after the user's input, and a request that only handles tool results can skip thinking even at `xhigh` or `max` effort.

(b) The three steps form one assistant turn, which ends when Claude gives its full response. Reasoning from the account lookup is still in the context when Claude reads the shipment result. This holds for all Claude models, so the answer would be the same for Claude Opus 4.6. An agent can also be built to keep its reasoning from one turn to the next, so that it is available when the customer asks a follow-up question. Other turns follow separate rules, and models differ in which earlier blocks they keep.

(c) Thinking uses space and money. It counts against the context window, and its tokens are billed. The API response reports those tokens, so the agent's owner can measure them per request instead of guessing.

*Common mistake.* Candidates often assume that reasoning is discarded once a tool has been called. Within the turn it remains, and the application must send the blocks back unchanged with the tool result.